**Our pipeline flags Access Transparency events as "verified" as soon as they arrive with a leaf index. A teammate calls that premature. Who's right?**

Your teammate is right. In Anthropic's transparency log (beta), the append-only signed record of your organization's Access Transparency events, `transparency_log_leaf_index` tells you only where to look. It is a pointer to a position and proves nothing about commitment. Treat the event as committed only after you verify inclusion: request `GET /v1/compliance/transparency_log/inclusion?leaf_index={index}` from the Compliance API and check the returned proof against the event bytes you fetched from the Activity Feed.

The index gets its value at the moment the event is appended to the log. It is not among the fields that form the leaf (the event's entry in the log), so leave it out when you rebuild that entry.